When a margin figure disagrees with the raw numbers behind it, the value recomputed from those components wins: EBITDA divided by Revenue for EBITDA Margin, Gross Profit divided by Revenue for Gross Margin. Growth gets similar treatment, since a pre-computed rate is not relied on when the current and prior values are at hand and (Current − Prior) / Prior can be worked out directly. Claude applies both checks during Step 3b, the derived-metrics pass of the tear-sheet skill in the S&P Global plugin (GitHub repository anthropics/financial-services).